**Q: Writing a latency target for a coding agent on the Claude API. Can I phrase it as "each response completes within N seconds"?**

That wording would miss much of what users wait through. For an agent, the wait that matters is the whole task: every call in the agent loop, plus everything between those calls. An agent could meet a per-response limit on each call and still keep someone waiting through many calls, with tool execution in between.

Phrase the target from the moment the task begins to the moment it is finished. Per-response measures such as time to first token and output speed then help explain which part of that total is long.